**Our platform team wants to apply standard bucket settings everywhere**

*They push a shared lifecycle rule and notification setup to every S3 bucket. Should the Enterprise Frontier Safeguards Case bucket be excluded?*

Yes, exclude it. For this beta feature, the setup file asks you not to edit the bucket's configuration after deployment, with one exception: setting `ReviewExpiryDays`. Editing lifecycle rules directly is risky because a bucket that lacks a required rule, or gains an expiry rule, fails **Test setup** or a later check.

Anthropic also doesn't recommend changing the bucket's own notification settings to get alerts. Two alternatives leave the bucket untouched: list `review-cases/` and `review-notices/` on a schedule with `ListObjectsV2`, or match CloudTrail data events in an Amazon EventBridge rule.